**`mode: observe` in a Claude Approvals policy file**

`mode: observe` is a line in `.claude/approvals.yml`, the policy file that tells Claude Approvals who has to approve a pull request. While the line is present, the **Claude Approvals** check displays what the rules would decide, and the rules are not enforced.

```yaml
version: 1
mode: observe
```

To start enforcing the rules, delete the `mode: observe` line. The starter policy includes it, so that policy begins in observe mode.